**Disabled human review while creating a workspace, got `transcripts_storage_required`. What's missing?**

Your Workspace needs External Storage for its transcripts. The Claude API's beta Create Workspace endpoint (`POST /v1/organizations/workspaces`) returns this code with HTTP 400 when the Workspace would have `inference_data_privacy.human_review` disabled while `inference_data_privacy.transcripts_storage` is not set to External Storage.

The reason lies in who does the reviewing. Once Anthropic's human review is disabled, your organization reviews its own flagged requests, and for this Workspace that storage is the only place it can receive them. `transcripts_storage` decides where copies of transcripts and cases (Anthropic's safety findings about those transcripts) go, and `internal` means no copies are made. Point it at External Storage, and send `efs-2026-10-01` in the `anthropic-beta` header.